**Q: I'm new to roofing. What does TAMKO's Columbus plant actually make, and what was going wrong there?**

TAMKO Building Products' plant in Columbus, Kansas, makes the polyester mat that reinforces the company's high-end shingles. The process melts polyester pellets, pushes them out as thousands of fine filaments, and lays those filaments into a sheet. The weak point is the filament: when one breaks, the line must stop and restart.

According to CEO David Humphreys, speaking to Anthropic, the line was running as many as 130 restarts a day in the winter of 2023 to 2024. He described it as the most persistent problem in that plant's history. Humphreys also named Columbus as the moment he knew AI was going to work for TAMKO.